Anthropic's legal team changed two recurring tasks after adopting Claude Cowork, according to Anthropic. Regulatory monitoring across dozens of jurisdictions shifted from reading everything to reading what Claude flagged and deciding. Biweekly legal updates for the executive team, which used to take the better part of a day to compile, took a fraction of that time because Claude did the synthesis across intake tickets, Slack threads and matter status.